# How to set up the support-desk example in single-agent-loop-kit

The GitHub repository anthropics/single-agent-loop-kit ships a runbook, `examples/support-desk/RUNBOOK.md`, in which Claude Code audits a multi-agent system, folds one of its subagents and reports numbers from before and after the change. The system under audit is the support agent of Tamberwick Home, a fictional appliance retailer. It lives in `app/` and consists of a router in front of six specialist subagents. These steps prepare a machine for that exercise.

1. Move into the example folder and run the smoke check. It uses an offline stand-in for the model, so Python 3.10 or newer is the only requirement, and it needs no key, installs nothing and spends nothing. The stand-in follows keyword rules, which is why this run gets no score.

   ```bash
   cd single-agent-loop-kit/examples/support-desk
   KIT_MODEL=fake python3 evals/run_eval.py --variant smoke
   ```

2. Put the Anthropic SDK in a virtual environment. Homebrew's Python and most recent Linux system Pythons reject a bare `pip install`.

   ```bash
   python3 -m venv .venv
   source .venv/bin/activate
   pip install anthropic
   ```

3. Supply a credential and name the Claude model. Any credential that the SDK can find will do in place of the key.

   ```bash
   export ANTHROPIC_API_KEY=<your key>
   export KIT_MODEL=<the Claude model id you use>
   ```

4. Turn the folder into a git repository so that the fold can be made on a branch you can discard. Leave this step out if the kit is already a git checkout.

   ```bash
   git init && git add -A && git commit -m "Starting point"
   ```

When the time comes to open Claude Code, run `claude` in this same terminal. The eval runs that it launches then see the virtual environment and both exported variables.